**Q: Just started my first runner for a Claude Code self-hosted environment. What should change on claude.ai, how long does it take, and where's the runner listed?**

A: Look at the **Cloud environments** page in admin settings (claude.ai/admin-settings/cloud-environments). Within a few seconds of the runner starting, your environment's status moves from **No runners deployed** to **Healthy**.

To see the runner itself, the process on your host that executes sessions, open the environment, go to its **Activity** tab, and select the **Runners** view. Without access to that admin page, the `Registered: runner_id=<runner-id>` line in the runner's log tells you the same thing. Self-hosted environments are in public beta on Team and Enterprise plans.